**Matching connector use by product**

A rule for detecting connector (MCP server) calls in Compliance API local session transcripts has to differ by product. For Claude Science, it must inspect the code in a `repl` block's `input`, where the calls are embedded. For Cowork and Claude Code sessions in a Claude Enterprise organization, checking the tool name is enough, since every connector tool is invoked as a separately named tool. The server and tool both appear in the `tool_use` block's `name`, in the form `mcp__<server>__<tool>`.